Searching the Compliance API Activity Feed won't inform you about the bucket you brought to Claude Platform as customer-owned storage under Enterprise Frontier Safeguards. Access Transparency, the record of people at Anthropic viewing your data, currently has no entries for data kept there. When the bucket is in Amazon S3, check what your own AWS account records about Anthropic's calls to it, using AWS CloudTrail.